**Q: How exactly does Anthropic's tech-debt skill turn its scores into one number for ranking?**

The tech-debt skill in the Engineering plugin (anthropics/knowledge-work-plugins) uses this formula:

```
Priority = (Impact + Risk) x (6 - Effort)
```

Each input is scored 1-5. Impact is how much the item slows the team down, Risk is what happens if it isn't fixed, and Effort is how hard the fix is. Subtracting Effort from 6 inverts it, so easier fixes get a larger multiplier. As an illustration, an item with Impact 4, Risk 3 and Effort 2 scores (4 + 3) x (6 - 2) = 28. The same item at Effort 5 scores (4 + 3) x (6 - 5) = 7.